**Worked example: reading the Python drain loop for a self-hosted sandbox**

A Claude Managed Agents self-hosted worker that is woken by a webhook has to empty the environment's work queue. Here is that loop in the Python SDK, using the beta environments interface.

```python
import os
import anthropic

environment_key = os.environ["ANTHROPIC_ENVIRONMENT_KEY"]
environment_id = os.environ["ANTHROPIC_ENVIRONMENT_ID"]
client = anthropic.AsyncAnthropic(auth_token=environment_key)


async def drain() -> None:
    async for work in client.beta.environments.work.poller(
        environment_id=environment_id,
        environment_key=environment_key,
        block_ms=None,
        reclaim_older_than_ms=2000,
        drain=True,
        auto_stop=False,
    ):
        await client.beta.environments.work.worker(workdir="/workspace").handle_item(
            work_id=work.id,
            environment_id=environment_id,
            session_id=work.data.id,
            environment_key=environment_key,
            work_secret=work.secret,
        )
```

The environment key appears three times: as the client's `auth_token`, as a poller argument and as a `handle_item` argument. Both it and the environment ID come from environment variables.

The poller claims items and yields them. With `block_ms=None` it does not block, and with `drain=True` the `async for` ends when the queue has nothing left. `reclaim_older_than_ms=2000` concerns items leased to a dead worker, which the poller claims again. `auto_stop` is off because `handle_item` already force-stops the item that it serviced.

`handle_item` services one item that has already been claimed and does no polling. Two of its IDs are easy to swap: the work ID is `work.id`, while the session ID is `work.data.id`. The `workdir` given to `worker(...)` is `/workspace` here.

The loop body has no branch on `work.data.type`. Work items that do not belong to a session are skipped by `handle_item`, so every yielded item can go straight to it.